**How do I save my controls-documentation setup as a skill in Claude Cowork?**

*The package came out the way we like it and I don't want to re-explain our standards next time. Can I save this somehow?*

Save it as a custom skill, which runs the task with your standards from then on. First tell Claude your own rules, such as your risk and control matrix (RCM) columns and your control-ID scheme. Then, in the same Claude Cowork task, ask:

```
Make what we've done in this task so far into a skill called /controls-package.
```

Review the skill, and save it if Claude hasn't already done so. The whole thing takes a few minutes of conversation.